Every Monday, an operations lead at a courier company pastes a screenshot of delivery figures into the team chat. By Wednesday the picture is out of date, and nobody can interact with it to look closer.

For data held in a MotherDuck warehouse, the MotherDuck integration in the Claude marketplace offers an alternative called a Dive. A Dive is an interactive visualization that lets a user save an answer and share it with their team. The listing describes Dives as "staying up-to-date with your latest data," which addresses the stale screenshot, and their interactivity addresses the fixed image. After adding the integration to Claude, which connects the assistant to the warehouse, she can create a Dive for the delivery question, save it and share it with her colleagues.